Preparing for a company rename, Sven created an extra field in Google's directory holding each employee's current Claude address. He pointed one setting at it and assumed the job was done. His company signs in to Claude through Google and does not sync its directory.

For an email domain change under Google Workspace single sign-on, two settings in the Claude SAML app must be switched from Primary email to that custom user attribute:

- the source of the email attribute, under Attribute mapping
- Name ID, under Service provider details

Both values need to stay the same for each user when their primary email changes, so changing only one is not enough. Sven also keeps both settings in place after the move. The method doesn't work with Google directory sync (SCIM), which always sends the primary email; those organizations keep the old domain as primary and add the new one as an alias.